# Decision guide: settings questions after updating to Claude Code 2.1.282

Match the symptom to the change in version 2.1.282 that bears on it.

**Telemetry variables in a project's settings no longer take effect.** Check what the variable does. If it turns on OpenTelemetry export, sets the export endpoint or captures content, as `CLAUDE_CODE_ENABLE_TELEMETRY` and `OTEL_LOG_*` do, then project and local settings now ignore it. To see which variables in the project's settings files were ignored, or which turned telemetry off, read the startup notice, run `/status`, or run:

```bash
claude doctor
```

**A project's `sandbox.excludedCommands` entry is disregarded.** Ask two questions. Do managed settings or `--settings` set `allowUnsandboxedCommands: false`? Do managed settings set `allowManagedDomainsOnly: true`? A yes to either means that entries from project and local settings are ignored.

**`claude --chrome` is blocked and the organization uses an exclusive `managed-mcp.json`.** The error names `allowClaudeInChromeWithManagedMcp`. This is a managed setting, added in 2.1.282, that allows Chrome and the exclusive file to be used together.

**Claude's paragraphs stretch across a very wide terminal.** Use the `maxProseWidth` setting, also new in 2.1.282. It places a cap on the width of Claude's prose. Tables and code blocks are exempt and continue to use the full width, so a wide table after setting the cap is expected behavior.